**Must I get Security Center permissions before calling the Compliance API?**

*I maintain a script that reads Security posture through the Compliance API. I can't open that page in claude.ai myself. Should I request Can view so the calls go through?*

You don't need it for that purpose. When the Compliance API answers a call, it does not check any member's access to the Security posture page. **Can view** and **Can manage**, the settings in a custom role's **Security posture** row, govern what a member can do on the page in claude.ai.

The page's on or off state is what can affect your script. If someone turns the page off, the Compliance API's Security posture endpoint returns 404 for your organization until the page is turned on.